**Naming what must stay untouched**

An open-source contributor, Lena, wants a cluttered configuration loader tidied in a project she has never cloned. Her worry is that the tidy-up will also rename functions that other people's code calls.

A Claude Code cloud session suits the job, since it works on any GitHub repository she has access to, on cloud infrastructure, with no local setup. Claude works independently there, so her prompt should define two things: what should change and what should stay the same.

```
Move the parsing logic out of the config loader into its own file.

Keep the same:
- all public function names
- the default settings

Ensure all tests still pass.
```

The first line states the change, and the list states what Claude is to leave alone. Lena can start the session from claude.ai/code and review the pull request when Claude finishes.